A `404` from every log endpoint is the expected result when an organization on Claude Platform has had Access Transparency enabled but no Access Transparency event has been recorded for it since. There is nothing to read yet, because that first post-enablement event is what causes the log to be created. This behavior belongs to the transparency log, the beta feature of the Compliance API for verifying Access Transparency events.